**Is there an IFTTT thing for Claude, and where do I get it?**

Yes. IFTTT is listed in the Claude marketplace at claude.com/marketplace/plugins/ifttt, under the tagline "Connect, control, and automate 1,000+ apps with IFTTT". The listing has an "Add to Claude" link, which opens in a new tab, and that is how you add IFTTT to Claude. After you connect it, the listing says, Claude can run actions, query data, and manage your IFTTT automations from the chat.